`[]anthropic.TextBlockParam` is the type used for a system prompt in the Anthropic Go SDK. A system prompt is a set of instructions supplied apart from the conversation's messages. Each element of the slice is a text block with a `Text` value, and the slice is assigned to the `System` field of `anthropic.MessageNewParams`.

```go
message, err := client.Messages.New(context.TODO(), anthropic.MessageNewParams{
	Model:     anthropic.ModelClaudeOpus5_6,
	MaxTokens: 1024,
	System: []anthropic.TextBlockParam{
		{Text: "Be very serious at all times."},
	},
	Messages: messages,
})
if err != nil {
	panic(err)
}
```